Going from raw CITE-seq counts to a processed AnnData object and a trained totalVI model takes one function call in the scvi-tools skill of Anthropic's Bio-Research plugin. The inputs are the RNA counts and the protein counts, each raw and each in its own AnnData object. Unless overridden, 4000 highly variable genes (`n_top_genes`) and 20 latent dimensions (`n_latent`) are used, and `batch_key` is `None`. The skill's totalVI reference names the function `analyze_citeseq` and calls it like this:

```python
adata, model = analyze_citeseq(
    adata_rna,
    adata_protein,
    batch_key="batch"
)
```